Example interactions in a support prompt for the Claude API have one selection test: each should be representative of the ideal customer interaction, meaning the exchange the business would like a real customer to have. They are not restricted to plain questions and answers. An example can include a guardrail, which is a limit on what the assistant says or does, and it can include a tool call. In Anthropic's Acme Insurance prompt, one example declines a commercial insurance request, and another gathers vehicle details for a quoting tool.